The service that registers end customers and the service that sends their Claude requests don't need equal permissions. Tagging a request with a customer's `uprof_` ID takes nothing beyond the ability to call the Messages API with a credential from the customer-serving organization. Creating or managing the user profiles behind those IDs asks for more, though not an Admin API key: the developer role or higher, and an access token for that same organization, obtainable for instance through Workload Identity Federation, scoped `workspace:developer`.